Users of a persona-driven chatbot ask about all sorts of things, from confidential company matters to unclear documents, and the developer wants Claude to stay in role throughout. A useful step is to write down the common situations in advance, add the expected response beside each, and include that list in the prompt. The list "trains" Claude, by prompting, to deal with diverse situations without breaking character. The technique is known as preparing Claude for possible scenarios.